**After updating Claude Code, double-tapping Ctrl+L in fullscreen stopped clearing my conversation, and `claude mcp list` marks some servers with a new symbol. What happened?**

Both changes arrived in Claude Code 2.1.238. In fullscreen, Ctrl+L and Cmd+K now always just repaint, because the double-press `/clear` shortcut was removed. With that change, 1-row nvim terminals no longer trigger automatic `/clear` loops.

The symbol marks disabled MCP servers. `claude mcp list` and `claude mcp get` now show such a server as `⊘ Disabled`. Earlier versions connected to disabled servers for a health check, and these two commands no longer do that.